**Keeping a growing agent conversation cached on the Claude API**

To let each call in a Python agent loop read repeated content from the prompt cache, tag three places with `"cache_control": {"type": "ephemeral"}`. The system prompt text (`prompt`) gets the first tag:

```python
system = [{"type": "text", "text": prompt, "cache_control": {"type": "ephemeral"}}]
```

Before every request, copy the conversation (`history`, whose messages hold lists of content blocks) and tag the final block of the opening and latest user turns:

```python
messages = list(history)
for k in {0, len(messages) - 1}:
    *before, last = messages[k]["content"]
    messages[k] = {"role": "user", "content": [*before, {**last, "cache_control": {"type": "ephemeral"}}]}
```

Pass `system` and `messages` to `client.messages.create`. The three tags are explicit cache breakpoints, out of a maximum of four.